# How to show live progress from a Claude API agent

Suppose users watch an agent work and want to see activity as it happens. Four pieces of the Claude API feed such a view, and they can be settled in this order.

1. **Handle the stream by event type.** Streaming arrives as defined event types, so write the client around them. The list, SDK examples and best practices are at `https://platform.claude.com/docs/en/build-with-claude/streaming.md`.

2. **Find out how your model treats thinking.** Thinking configuration is per model. If the design assumes that thinking can be off, query the Models API to check whether the chosen Claude model can run without it. `https://platform.claude.com/docs/en/build-with-claude/thinking.md` shows how and gives each model's configuration.

3. **Pick a thinking display option.** The display options come with beta headers, and they have their own streaming behavior, which the client from step 1 has to handle. The same thinking page describes them, states which models write progress updates and explains how thinking relates to effort. Confirm that your model is among those that write progress updates before the interface depends on them.

4. **Wire in the tools.** The tool definition schema, the `tool_choice` options and the handling of tool results are at `https://platform.claude.com/docs/en/agents-and-tools/tool-use/overview.md`. If the agent uses async tools, continue with the seven pages in `https://platform.claude.com/docs/en/agents-and-tools/tool-use/`: `async-tools.md`, `make-tool-calls-async.md`, `async-tool-loop.md`, `handle-async-tool-output-safely.md`, `manage-async-tool-calls.md`, `async-tools-with-other-features.md` and `async-tool-errors.md`.